The infringement-triage skill in Anthropic's ip-legal plugin (claude-for-legal repository) lists how four non-US patent systems differ from the US one. Germany has utility models (Gebrauchsmuster), the Schneidmesser/Kunststoffrohrteil questions for the doctrine of equivalents, and bifurcated validity/infringement proceedings. China has utility models (shiyong xinxing), CNIPA examination and different claim construction. Japan has utility models, JPO examination and a narrower doctrine of equivalents. For Europe's unified patent court, the skill notes UPC procedure as of 2023.